The maintainer of a documentation site runs a GitHub Actions workflow that has Claude proofread changed pages. He wants Anthropic to trust the tokens GitHub signs for that workflow and needs to know how to declare who the signer is.

In Workload Identity Federation this is a federation issuer (`fdis_...`), which registers an OpenID Connect (OIDC) identity provider with the Anthropic organization. It takes two pieces of configuration: an issuer URL, and a JWKS source that tells Anthropic how to get the public keys for verifying signatures.

The issuer URL must be the exact value of the `iss` claim in the provider's JWTs. For GitHub Actions an example is:

```
https://token.actions.githubusercontent.com
```

An EKS cluster's value looks like this:

```
https://oidc.eks.us-west-2.amazonaws.com/id/EXAMPLE
```

He should copy the value from a token's `iss` claim character for character.